To have Claude comment on a pull request both when it is opened and when new commits arrive, a GitHub workflow triggers on `opened` and on `synchronize`, the type that covers new commits:

```yaml
on:
  pull_request:
    types: [opened, synchronize]
```

Review comments are then expected to land directly on the pull request, with inline annotations where they are appropriate. This trigger belongs to the "Basic Example (No Tracking)" in Claude Code Action's `docs/solutions.md` guide.